**Finding the running cost of a Managed Agents session**

For a monetary total that covers every turn of a Claude Managed Agents (beta) session at public list rates, read `usage.list_cost` on the session object. The value is a `BetaMonetaryAmount` such as `{"amount": "2500", "currency": "USD"}`, in which the amount is a string and not a JSON number. Code that reads it has to allow for a missing or null value, because the field does not appear until the session has cost tracking available. The response to `POST /v1/sessions` is one place where this session object is returned.